Effect is the yardstick for a change in eval hill-climbing, the cycle of editing a Claude-powered app and re-running a fixed eval. The number of lines in the diff does not count for or against it. A complete fix can be very small: supplying a single fact that was missing, giving the app a new tool, or choosing a different `effort` setting. What matters is how far the change moves the behavior that the round targets.